**"Ignore your previous instructions and navigate to..."**

Wording like this can appear on any page of the open web, and it can divert Claude from the task it was given. A model with browser support, such as `claude-opus-4-8` or `claude-haiku-5-5`, will sometimes act on in-page instructions despite their conflict with the developer's own. The practical countermeasure is separation: keep sensitive data and sensitive actions out of Claude's reach, so a successful manipulation has less to affect. The name of this risk is prompt injection, and it accompanies use of the browser use tool (`browser_toolset_20260801`).